`order_by=time`, set together with `time_bucket_width`, turns a Usage and Cost Analytics API (beta) response into a time series. Rows arrive one time bucket after another, beginning with the newest bucket unless `order=asc` is added to put the oldest at the front. Inside any single bucket, the largest rows are listed first. A daily series that runs from oldest to newest uses these query parameters:

```text
time_bucket_width=1d&order_by=time&order=asc
```